**`ref`: malformed values and missing branches**

`ref` on the Claude Enterprise Plugins API's `validate_repository` endpoint draws a `400` when it is empty, exceeds 255 characters, contains `..`, or uses anything except ASCII letters, digits, `.`, `_`, `-`, `+`, and `/`. A well-formed `ref` naming a branch that the repository lacks is not an HTTP error: the report has `valid: false`, and `manifest_error` says the branch was not found. In Python:

```python
client = anthropic.Anthropic()

report = client.organization.plugin_marketplaces.validate_repository(
    repository_url="https://github.com/example-org/claude-plugins",
    ref="release-candidate",
)
print(report.valid)
```